To tell that a session on a self-hosted Claude Managed Agents server is retrying, look at its events rather than its status. The status remains `running` throughout, and monitoring code that filters on `rescheduling` gets an empty result. The signal is a `session.error` event with the type `retrying` in its retry field, which is `RetryStatus` in C# and Go, `retryStatus` in Java and PHP, and otherwise `retry_status`.